`last_heartbeat` is a string field in the response of Record Heartbeat, the beta Claude API endpoint `POST /v1/environments/{environment_id}/work/{work_id}/heartbeat` that maintains the lease on a work item in a self-hosted sandbox environment. It holds the RFC 3339 timestamp of the most recent heartbeat recorded for that work item. If no heartbeat has been recorded, the field contains an empty string.